An efficiency-first start puts Claude Haiku 5.5 into the implementation at the outset, followed by thorough testing of the use case and an evaluation of whether performance meets the requirements. On Claude Platform it is best for initial prototyping and development, applications with tight latency requirements, cost-sensitive implementations, and high-volume tasks that are straightforward. The approach permits quick iteration, lowers development costs, and is often sufficient for many common applications.